**My Python tool loop got `stop_reason` "pause_turn" back from the Messages API. Is that an error? Should I send "please continue"?**

It isn't an error, and you don't need to write an extra user message. A `stop_reason` of `"pause_turn"` means that a long turn was paused. The manual zoom-tool loop in the Claude Cookbook resumes it by appending the response content unchanged as an assistant message and calling `client.messages.create` again:

```python
if response.stop_reason == "pause_turn":
    messages.append({"role": "assistant", "content": response.content})
    continue
```

Here `messages` is the conversation list, and `continue` returns to the top of the loop, where the next API call happens. This check comes first, before the loop looks for tool calls. The manual loop doesn't limit how often it resumes, so add a cap for production; the Cookbook's `tool_runner` version allows 5 such re-entries.